A laptop goes to sleep while a film-festival programmer's app is following an agent that sorts submissions. On wake, the app reconnects and updates resume, but several of the agent's notes from the gap are absent.

A new stream on a Claude Managed Agents session (beta, header `managed-agents-2026-04-01`) does not replay the past. It delivers only events emitted after it opens. The earlier ones are in the session's event history, so a reconnect that loses nothing uses both, in this order:

1. Open a new stream.
2. List the full event history, which includes the notes from the gap, and put every event ID into a set.
3. Read the live stream and drop any event whose ID is already in the set.

Opening first leaves no hole between history and stream, and the ID set removes the overlap. Sessions with async tools also need unanswered calls in the history answered.